A 1920x1080 frame sent through the Zoom Meeting SDK virtual camera occupies 3,110,400 bytes. That figure comes from 2,073,600 bytes of luminance in the Y plane plus two 960x540 planes, U (Cb) and V (Cr), at 518,400 bytes apiece. In general the size equals width × height × 1.5, since U and V are stored at half the width and half the height of Y and come after it. The Zoom plugin's Windows example identifies this layout as YUV420 (I420).